A user deletes a scheduled task, and sessions are deleted as a result. Searching the Claude Compliance API Activity Feed for the activity that normally marks a cloud session's deletion finds nothing for those sessions. This is a different situation from late arrival, where the record follows hours or days after the session's chat is deleted by the Compliance API or a retention policy. Sessions removed through a scheduled task's deletion get no `ccr_session_deleted` activity at all.